Someone who wants to put a job search in order can find a plugin for that purpose in the Claude marketplace. The plugin, which is marked "Anthropic verified", is credited to a maker named Simon Ho, and it goes by the name Parcel. Its page is at claude.com/marketplace/plugins/parcel.